Before writing any code, a developer at a car wash subscription business wants to know what to set up. The plan is to try automatic sorting of member messages on a laptop, then run it as a background service that handles incoming tickets.

On the Claude side, ticket routing has two prerequisites. The first is the Anthropic SDK, installed in the project. The second is a credential for the Claude API.

The kind of credential can follow where the code runs. CLI sign-in is an option on the developer's own machine, which suits the laptop experiments. Workload Identity Federation is an option for a service, which suits the deployed router. These two are examples of credentials for the Claude API, so the developer can use the first while prototyping and the second once the sorter runs as a service.